An editor spends whole afternoons in one long conversation with Claude in Word, and the platform engineer supporting her team wants to know how often such conversations get condensed and by how much.

Office agents summarize a conversation automatically when its context approaches the window limit. Each summarization emits one `agent.compaction` span (SpanKind CLIENT) to a custom OpenTelemetry collector, which Claude Enterprise organizations and Amazon Bedrock, Google Vertex AI or gateway deployments can set up. The span carries:

- `compaction.pre_tokens`: token count before summarization
- `compaction.post_tokens`: token count afterward
- `compaction.tokens_saved`: the delta
- `compaction.success`: a boolean
- `compaction.trigger`: currently always `reactive`

Counting these spans per `session.id` shows the frequency, and `compaction.tokens_saved` shows the size of each reduction. Grouping by `compaction.trigger` reveals nothing at present, since it has one value.